A podcast network's developer submits a large bulk job to Claude to write show notes for its back catalog. Midway, the service holding the network's encryption key has an outage, and he starts writing a script to resubmit whatever failed.

The script may be unnecessary. His workspace uses a customer-managed encryption key (CMEK), stored in the network's key management service (KMS), and the job runs on the Message Batches API. When requests fail because Anthropic can't reach the key, the Message Batches API retries them for you. It continues until the key is available or the batch expires.

His effort is better spent restoring the KMS before the batch expires, because the automatic retries end there. Direct Messages API calls differ: they return a 503 error with the code `cmek_key_unreachable`, and the caller does the retrying.